Months ago, Hana put a line in her Claude Code settings to choose the default model for her parallel workers. After an update, the workers stopped following it, although the line is still there and spelled correctly.

The line was `teammateDefaultModel`, a setting for Claude Code agent teams (the experimental feature enabled with `CLAUDE_CODE_EXPERIMENTAL_AGENT_TEAMS=1`). It was removed in v2.1.234, and Claude Code ignores a leftover value. To choose a teammate's model now, she names the model in the prompt that she gives the lead session:

```text
Spawn 4 teammates to refactor these modules in parallel. Use Sonnet for
each teammate.
```

When nothing names a model, whether the prompt, a subagent definition, a mod's `agent.spawn` hook or `CLAUDE_CODE_SUBAGENT_MODEL`, the teammate runs on the lead's current model.